Pauses can appear in a Claude Messages API stream that involves tools: no events arrive for a while, and then several `content_block_delta` events follow with chunks of partial JSON. During the gap, the model is generating a value for a tool call. The pattern comes from the API's default buffering of `tool_use` input, which releases a key and its value in `input` only once they are complete.